**When is it safe to treat the session as idle?**

*The agent finished responding, but my Claude Managed Agents session hasn't gone idle. Async tools are on.*

The end of a response isn't enough. With async tools (beta, header `managed-agents-2026-04-01`), a thread stays `running` while the agent responds, a script computes, or the server runs a call. That holds even when another call waits on you. The session goes idle only when no thread is `running`, so one busy script in any thread keeps it from going idle.

You can keep watching the same signals as before, because async tools add no status, stop reason, or event type. They change only the points at which a thread's status changes.